The tenant ID for a Claude for Government deployment is provided by Anthropic during onboarding. An agency needs it to build the allowlist for tenant restrictions, which its proxy sends in the `Anthropic-Allowed-Tenant-Ids` header. An administrator who does not have the ID on hand can contact Anthropic support and ask for the tenant ID for their deployment.